Several ways of joining an organization show up in the Compliance API's effective organization settings. Joining through an invite link is reported by `invite_link_enabled` (admin setting "Invite link"). Finding the organization by email domain, then joining or asking to join, is reported by `discoverability_enabled` (admin setting "Discoverable", in the list of domains), with the eligible domains in `discoverable_domains`. Whether someone who found the organization or was invited by a member gets in with no admin approval is reported by `join_request_auto_approval_enabled` (admin setting "New member approval").